# Worked Example: A Plugin That Grows the Tool List

A team runs a coding assistant on Claude Fable 5.2 through the Claude API. That model has preserved thinking: each `thinking` block carries a `signature` recording the `system` prompt, the `tools` and the messages that came before it, and the API requires a match when the block is replayed. The team's harness (the code that builds each request) adds tools whenever a plugin connects, which rewrites what was already sent. They have an eval, so they test their migration as an A/B/C experiment, giving all three arms one frozen set of inputs.

**Arm 1: today's harness.** Nothing is rerun. The team takes the score that the eval already holds, then searches those runs for 400 errors from the prefix check. They find none, which is the condition for calling that score a clean baseline.

**Arm 2: today's harness with `drop_block`.** The plugin behavior stays unfixed. With `drop_block`, a mismatch loses the reasoning after the edit point instead of failing the request. The setting goes into the eval runner's configuration, and production code never receives it for this experiment.

**Arm 3: the repaired harness.** Once the migration fixes are applied, the same inputs run again, with `drop_block` still set so that any remaining break gets reported.

The team writes down its pass condition before looking at Arm 3. The test slice has to produce no `prefix_binding_mismatch` entries, and the eval score has to land within noise of Arm 1. Meeting one half is insufficient: a slice with no mismatch entries but a score clearly below Arm 1 misses the target, and so does a matching score with mismatch entries still present.